**A teammate mentioned that Access Transparency checkpoints from Anthropic are getting a second signature. What is it, and does it replace the ECDSA one?**

It is an addition. In the Access Transparency log (beta, on the Claude Compliance API), an `ml_dsa_65` key signs alongside the ECDSA key `1dff5fe4` from 2027-02-05. Its key hash is `acf4766b` and its SHA-256 fingerprint is `acf4766bb0f726acbfadbd97c1234eaafdc2ff8442dbc7e56f4b8ac8528d336a`.

Checkpoints, the signed statements that commit to the log's entries, carry both an ECDSA and an ML-DSA-65 signature when served from February 5, 2027. Those served earlier have the ECDSA signature alone. The `log_keys` array returned by `GET /v1/compliance/transparency_log/keys` includes the ML-DSA-65 key once that key begins signing.